**Q: I'm on a Team plan and made a project in the new projects beta, but I can't figure out how to share it with my coworkers. What am I missing?**

Nothing is broken. The new version of Claude projects (beta) is private to the person who creates it and cannot be shared at all. Visibility and sharing features apply only to classic projects.

For a classic project, two conditions have to hold. You need a Team or Enterprise plan, and your organization needs public projects and project sharing enabled. Admins can switch off either one, so if a classic project won't share, check with your admin about those settings. When colleagues need access to a project, build it as a classic project.